The Terraform lock file, once committed, gives you the say over when a configuration moves to a new release of the Anthropic Terraform provider. That control matters because the provider is in beta. During the beta, resource types can change, and so can their arguments, in ways that require you to update your configuration. Commit the lock file so that taking a new release is a step you choose.